**Accepted, absent and unknown keys in `BrowserToolsetConfigs`**

`BrowserToolsetConfigs`, the per-member configuration object for `browser_toolset_20260801` in the Claude Messages API, treats keys in three ways. Every member tool's name is an accepted key. Wherever a member's key is absent, that member's defaults apply. Unknown keys are rejected, because the set of fields is the complete member set of this toolset version.